**Claude Fable 5 finishes my tasks correctly but takes ages. Can I speed it up without wrecking quality?**

Reduce effort. On Claude Fable 5, `output_config.effort` is the primary control for trading off intelligence, latency, and cost. Lowering it is the right move when a task completes but takes longer than necessary, or when you want a faster, more interactive working style.

The default, `high`, is the starting point for most tasks. Use `medium` or `low` for routine work and `xhigh` for the most capability-sensitive workloads. Lower settings on Claude Fable 5 still perform well and often exceed `xhigh` performance on prior models.

For jobs that stay at `high` or `xhigh`, set a large `max_tokens`, since it is a hard limit on thinking plus response text.